**WebFetch failures when `api.anthropic.com` is blocked**

A Claude Code user on Amazon Bedrock or another third-party provider may see WebFetch requests fail on a network that blocks `api.anthropic.com`. The cause is the WebFetch domain safety check, a hostname lookup against Anthropic's blocklist that runs on every provider. One fix is to allowlist `api.anthropic.com`. The other is to disable the lookup with `skipWebFetchPreflight: true` in settings, after which WebFetch tries any URL, so `WebFetch` permission rules are the way to restrict reachable domains.